**Q: I've spent ages teaching another AI assistant how I work. Is that context stuck there, or can I carry it to Claude? And could I get it back out later?**

It moves in both directions. Claude lets you transfer memory between Claude and other AI providers. Going in, you import memories from another provider using Claude's built-in import flow, which is available on Free, Pro, Max, Ultra, Team, and Enterprise plans on the web and Claude Desktop. Going out, you export your Claude memory, either to keep as a backup or to migrate to another service. Memory imports are experimental and still in active development, so Claude may not always successfully incorporate what you bring in.